`high` effort gives a common setting for lining up four Claude models, each working alone, on Anthropic's internal agentic-coding benchmark of 370 repository tasks. Claude Fable 5.2 scored 93.5%, Claude Opus 5.5 scored 88.4%, the released Claude Fable 5.1 scored 85.7% (317 of 370 tasks on October 7, 2026), and Claude Sonnet 5.5 scored 77.8%. Five attempts per task stand behind the Claude Opus 5.5 number, while the other three models had one attempt per task.